A data platform lead at a global consumer brand is asked to let staff in many countries pose questions and receive answers with charts. He wonders whether anyone has done this at large scale by dividing the work among several cooperating AI components.

L'Oréal has, according to Anthropic's article "How leading retailers are turning AI pilots into enterprise-wide transformation". The company built a multi-agent system, meaning a design in which multiple AI agents work together, with Claude at the core. The system orchestrates 15+ specialized agents. Together they transform user questions into insights and visualizations.

On scale, Anthropic reports that the system does this for 44,000 employees across 150 countries. The article lists L'Oréal beside Shopify and Lotte Homeshopping as an example of what retail AI progress looks like in practice.